Claude Opus 5's SWE-bench Pro figures from Anthropic all date to August 4, 2026. The default-effort figure is an average of two runs, and the `low` effort figure comes from one run. Each turn was capped at 16,384 tokens, the same cap that Anthropic applied to its Claude Opus 5.5 runs on September 19 to 20, 2026. These results come from Anthropic's own subset of the coding benchmark and are not comparable to the public leaderboard.